The Enterprise Analytics API returns per-user usage and cost reports across Claude surfaces, Claude Code included. It is available on the Claude Enterprise plan, where a Primary Owner turns it on and creates a key. Organizations on the Teams plan get per-user numbers another way: they export the spend report CSV from org analytics, which lists token usage and estimated spend per user and per model.